A contractor building a warehouse inventory agent has credentials and request headers sorted out. Before choosing which client organization to build in, he asks whether any organization-level setting could rule one out.

One can. Claude Managed Agents, the beta harness that runs Claude as an autonomous agent, requires an organization without HIPAA readiness enabled when it is used with cloud or self-hosted sandboxes. A cloud sandbox is managed by Anthropic, and a self-hosted sandbox runs on the customer's own infrastructure. The condition covers both, so moving the sandbox onto the client's servers does not lift it. The contractor should confirm that HIPAA readiness is off in the organization he picks. The requirement sits alongside the fact that Managed Agents is not currently eligible for HIPAA Business Associate Agreement coverage.